Claude Haiku 5.5 accepts all five effort levels and is aimed at high-volume, latency-sensitive jobs such as classification, extraction and routing. Three of the levels map to everyday work:

- `medium`: most work, agentic coding included.
- `low`: chat, short tool tasks and simple, high-volume requests.
- `high`: knowledge work, longer agent tasks and strict instruction following.

Although `low` costs the least and responds fastest, it carries a warning. In long agent prompts, Claude Haiku 5.5 at `low` is more likely to skip a search, skip a check or stop early.